**Quick curl example for grabbing a plugin version's zip?**

This command calls Download Plugin Version Archive in Anthropic's Plugins API, which is available to Claude Enterprise organizations only:

```bash
curl https://api.anthropic.com/v1/organizations/plugins/$PLUGIN_ID/versions/$VERSION/content \
    -H 'anthropic-version: 2026-10-21' \
    -H "Authorization: Bearer $ANTHROPIC_API_KEY"
```

Set `$PLUGIN_ID` to the Plugin's `plugin_` ID and `$VERSION` to the Plugin Version's `pluginver_` ID; `latest` is not accepted. The key must be an Admin API key with `read:plugins` or `read:org_audit`, or a Compliance Access Key with `read:compliance_org_data` while the Compliance API is enabled. The response body is the `.zip` archive, and its attachment filename is not unique, so name the saved file from the two IDs.